The feature-risk-assessment skill in Anthropic's `product-legal` plugin runs a calibration check before finalizing. It compares the assessment with the Risk calibration part of `~/.claude/plugins/config/claude-for-legal/product-legal/CLAUDE.md` and asks whether the result fits this company or is generic. The assessment should reflect the actual regulatory posture, litigation history and risk appetite captured in the practice profile. As the skill's example puts it, a risk that is "High" at a company under a consent decree might be "Medium" at one that isn't.